**How to structure a native iOS integration with the Zoom Contact Center SDK**

These steps follow the iOS lifecycle that the Zoom plugin for Claude marks as confirmed in the samples validation summary of its contact-center skill. The plugin is partner-built and lives in the anthropics/knowledge-work-plugins repository. The iOS package that it checked was `ios-zccsdk-5.2.0.zip`.

1. **Set the context.** The pattern begins by setting this property:

   ```
   ZoomCCInterface.sharedInstance().context
   ```

2. **Initialize the service with an item.** This is called item-based initialization.
3. **Present with `fetchUI`.** This call follows initialization in the pattern.
4. **Forward app lifecycle callbacks to the SDK.** The app passes its own lifecycle callbacks along to the Contact Center SDK.
5. **Handle video reconnect through the rejoin handler path.** The summary names this path as the one to use for reconnecting video.

Two known inconsistencies in Zoom Contact Center material can mislead a developer working through these steps.

The first affects step 2. The plugin's validation found that some docs show a simplified signature, `service.init("EntryId")`, which passes a string. Current references put their emphasis on initializing with an item, and the confirmed iOS pattern matches those references.

The second affects error handling. An iOS error callback that has been deprecated still appears in older samples and older docs, the validation notes. Code copied from that material can carry the deprecated callback into a new project, so error-handling code taken from an older sample needs a check against current official docs.